# Reference Sheet: The 24 Tools of the Webflow Plugin for Claude

The Webflow listing on the Claude marketplace presents Webflow as a visual platform on which professional websites are built and run, with Webflow MCP as Claude's direct link to it. The listing names 24 tools. Twenty-one of them begin with the prefix `data_`, and three do not.

**Without the prefix (3)**

- `ask_webflow_ai`
- `asset_tool`
- `designer_tool`

**With the prefix, ending in `_builder` (3)**

- `data_component_builder`
- `data_element_builder`
- `data_whtml_builder`

**With the prefix, ending in `_tool` (18)**

- `data_agent_instructions_tool`
- `data_analyze_tool`
- `data_assets_tool`
- `data_cms_tool`
- `data_comments_tool`
- `data_component_tool`
- `data_element_tool`
- `data_enterprise_tool`
- `data_fonts_tool`
- `data_forms_tool`
- `data_localization_tool`
- `data_pages_tool`
- `data_scripts_tool`
- `data_sitemap_tool`
- `data_sites_tool`
- `data_style_tool`
- `data_variable_tool`
- `data_webhook_tool`

**Names that are easy to confuse**

Several entries resemble one another but are listed separately. `asset_tool` is singular and has no prefix, while `data_assets_tool` is plural and carries it. The words "component" and "element" each appear twice, once in a builder and once in a tool: `data_component_builder` sits beside `data_component_tool`, and `data_element_builder` beside `data_element_tool`. `data_sitemap_tool` and `data_sites_tool` are likewise two distinct tools. Only `ask_webflow_ai` ends in neither `_tool` nor `_builder`.